Claude Enterprise IP allowlist changes (beta) don't reach every surface at the same speed. The general figure is up to 15 minutes, but three places can take longer: connections that are already open, the Office add-ins, and Remote Tools. To verify the list of trusted IP ranges after saving, ask users on each network to confirm that they can still open Claude.